Twenty-four hours is the window in which results of asynchronous bulk work arrive on the Claude API. The window marks an expiry and does not amount to a service-level agreement (SLA). Anything user-facing should therefore be kept synchronous, despite the 50% token discount on offer. The asynchronous feature with these terms is batch processing.